Claude Code channels are distributed as plugins. A channel is an MCP server that pushes events into a running session, and you set one up by installing its plugin and configuring it with your own credentials. The research preview includes three platforms: Telegram, Discord and iMessage. Every supported channel plugin requires Bun (https://bun.sh), so it needs to be available whichever platform you pick.